**What should I measure to know that dropping `budget_tokens` didn't hurt us, and where do I see how much Claude thought?**

Before traffic moves, run a sample of real requests with adaptive thinking (`thinking.type` `"adaptive"`) and set the results beside your earlier extended thinking runs, for instance on Claude Opus 4.6. Compare three things: answer quality, latency and thinking token usage. The Claude API reports the last one in `usage.output_tokens_details.thinking_tokens`.

Look at `stop_reason` in the sample too. Responses that end with `max_tokens` ran out of room, and there are two fixes: raise `max_tokens`, or lower the effort level in `output_config.effort`. The `max_tokens` value has to leave space for both the thinking and the answer.